To find out whether prompt caching is really working in a Claude API application, don't rely on reading through the code that builds the prompt. A cache hit means that a call read a previously cached prefix and skipped reprocessing it. The evidence for such hits should come from the usage data for the calls.